**Seeing Claude Enterprise spend as a time series**

An organization on a Claude Enterprise plan that wants its USD cost laid out day by day, hour by hour or minute by minute can get it from the Claude API, provided it holds an API key with the `read:analytics` scope. The totals can stay combined, or they can be broken down by dimensions like cost type and model through `group_by[]`. One endpoint that returns this series is the legacy report named Get Cost Over Time, at this path:

```
GET /v1/organizations/analytics/cost_report?starting_at=2026-03-01T00:00:00Z&group_by[]=cost_type
```